**`--autocompact` and `CLAUDE_CODE_AUTO_COMPACT_WINDOW`**

`--autocompact` is a Claude Code flag that takes a size, and for one session that size takes precedence over the `autoCompactWindow` setting, which defines how many tokens of context fill up before automatic compaction. The environment variable `CLAUDE_CODE_AUTO_COMPACT_WINDOW` ranks higher still, overriding both the flag and the setting. The exception is when Claude Code ignores the variable's value, in which case the variable does not take precedence.